**Ruby SDK versions for thinking-related controls**

Removing thinking from the context became possible for Ruby developers on 2025-10-29, when anthropic-sdk-ruby 1.13.0 extended context management with a way to clear it. Configuring how thinking is displayed reached general availability on 2026-03-16, through the thinking display setting in release 1.24.0. An application using both Anthropic Ruby SDK features in that form needs 1.24.0 or newer.